Tracing a family tree can keep a genealogy site's agent busy for a long while between two lookups in the site's own parish-record index. The developer lets the SDK execute those lookups and does not want that helper to time out during a lull.

The helper is the session tool runner for Claude Managed Agents in the TypeScript SDK, and its `maxIdleMs` option governs the idle timeout. A value of `0` means no idle timeout:

```typescript
const runner = client.beta.sessions.events.toolRunner(session.id, {
  tools: [searchRecords], // built with betaZodTool
  maxIdleMs: 0,
});
```

With the timeout off, the site's code stops the runner by calling `runner.abort()` when its own event loop returns. That loop sends the `user.message`, answers confirmations and reconnects until the turn is over. Keep `@anthropic-ai/sdk` on its latest version, because an older runner can run a denied call.